A beekeeping-advice app is being planned with quick question-and-answer calls plus an agent that reviews a season's hive notes. Before picking a host, its developer asks where the location of Claude's processing can be controlled.

That control is called data residency, and its central parameter, `inference_geo`, takes `"us"` or `"global"`. Three platforms mark it Available. The Claude API and Claude Platform on AWS offer it for both the Messages API and Claude Managed Agents. Claude Models on Google Cloud (Anthropic managed) offers it for the Messages API only. Since the app has an agent half, the first two platforms cover everything.

The developer still has to check the chosen model, because only select models work and the lists differ. Claude Mythos 5, for instance, is listed on the Claude API but not on AWS.